A developer at a bike-sharing company ships her staff directory sync in stages. Her plan is to request a narrow key for the company's Claude Enterprise organization now, then edit it to add usage reporting next month.

That edit won't be possible. An Enterprise Admin API key, which programs use to manage and report on a Claude Enterprise organization, can't have scopes added after it is created. Scopes are the permissions that define what the key reaches, so choosing them is the first step: list every scope the program needs before clicking **Create key** in claude.ai.

For her project, reading members calls for `read:members` and the usage reports call for `read:analytics`, which first requires access to the Claude Enterprise Analytics API. If she finds a missing scope later, she can replace the key: create a new one, switch the program to it, check that calls succeed, and delete the old key.